For the Claude Opus family, structured outputs on Claude Platform is supported on seven models. With the feature, a request includes a JSON schema and Claude's response follows it. The supported Opus IDs are listed here:

- `claude-opus-4-5-20251101`
- `claude-opus-4-6`
- `claude-opus-4-7`
- `claude-opus-4-8`
- `claude-opus-5`
- `claude-opus-5-5`
- `claude-opus-5-6`